**So what actually happens in the merged Claude Enterprise app if I ask something small versus something big, like building a deck?**

Every conversation in the unified Claude experience, where chat and Claude Cowork are a single Claude, begins as a chat. A simple question still gets a quick answer there. The behavior changes when a task needs to run code or work with files: Claude continues in the cloud and then returns the finished result, such as a document, an analysis, or a deck. Asking for a definition would stay a short exchange, while asking Claude to work through your files and produce a presentation would move into cloud work and come back as the completed deck.